How can the maker of a piano-tuning service's scheduling agent be sure that the private calendar server answers? She is at the last steps of the Create session dialog box in the Claude Console, building a Claude Managed Agents session around an MCP server reached through an MCP tunnel (research preview on Claude Platform).

Under **Credential vaults**, which lists the vaults holding credentials for the session, she removes every vault the session has no use for. If one stays, she selects the checkbox confirming that she is authorized to use it. Then she clicks **Create session**.

The test itself is a request that the agent use one of the server's tools, such as "Use the calendar tool to list Tuesday's visits." A tool call followed by its result shows that the connection works.